**Q: I paused the ip-legal setup last week. I assume running it again means starting from scratch and answering everything twice?**

No, your earlier answers are kept. When `/ip-legal:cold-start-interview` runs again and finds a paused configuration, the cold-start-interview skill (from the ip-legal plugin in Anthropic's claude-for-legal repository) tells Claude to greet you with a choice: "Welcome back. You paused at [section]. Your earlier answers are saved. Pick up where we left off, or start over?" Starting over is available if you want it, but it is your decision. The skill states plainly that Claude should not re-ask questions you already answered. Resuming works from the partial configuration that was written to the plugin's `CLAUDE.md` file when you paused.